# Decision guide: Claude Academy completion badge or Claude certification exam

Two credentials relate to learning Claude, and they come from different programs. A completion badge is issued by Claude Academy, Anthropic's learning site. A Claude certification is earned through a separate exam program.

| | Academy completion badge | Claude certification exam |
|---|---|---|
| Cost | Free | Paid |
| How it is earned | Passing a course's quizzes on academy.claude.com | Passing a proctored exam delivered by Pearson |
| Who issues it | Claude Academy | Issued through Credly |
| Who can get it | Anyone signed in with a Claude account, including a free personal one | Only companies in Anthropic's partner program, through the partner training site |

**Choose a completion badge if** you want a free record that you finished a course. Every badge has a public verification link, so anyone you send it to can check that it is authentic. The verification page shows the issue date. A badge never expires, and it records the course as it stood when you took it. You are not required to re-certify when new Claude versions ship, though you may retake a course that has been substantially updated.

**Look at the certification exam if** your company is in Anthropic's partner program and you want the proctored credential. Outside that program the exams aren't available.

**Send questions to the right program.** Exam scheduling, exam access, vouchers and credentials earned by exam are all matters for the Pearson/Credly program. Claude Academy doesn't issue that credential.